**Q: I'm debugging a web app using the browser toolset in Claude's beta Messages API. The console-reading tool came back with nothing for a tab that was already open. Can I conclude the page logged no errors?**

You can't conclude that. The `read_console` tool returns console output, meaning log entries, errors and warnings, one line per entry, but only for a limited window: what has accumulated since the driver attached to the tab and since the last read. For a tab that predates the attach, an empty result does not mean there was no traffic. The window also affects repeated calls, because each read returns the entries accumulated since the previous read rather than the tab's whole console history.